Bidding closes on a lot in an online auction assistant, and the `place_bid` tool has to disappear. The app introduced that tool mid-chat with a full definition, so the developer tries to withdraw it by sending the same definition back.

In the Messages API's beta for mid-conversation tool changes, only `tool_addition` takes a by-value `tool_definition`. A `tool_removal` block takes a reference, so the withdrawal names the tool:

```json
{
  "role": "system",
  "content": [
    {
      "type": "tool_removal",
      "tool": { "type": "tool_reference", "name": "place_bid" }
    }
  ]
}
```

The `inline-tools-2026-09-15` beta header that allowed the definition also covers this removal, which applies from that point in the conversation onward. Removal isn't permanent. When the next lot opens, `place_bid` can return later in the same conversation, either defined again or re-offered through a `tool_addition` block.